Registering an identity provider and binding it to a service account are neighboring tasks in Workload Identity Federation on Claude Platform, and the SDKs place their Admin API accessors side by side. PHP code reaches them with `$client->organization->federation->issuers` and `$client->organization->federation->rules`. Java and Rust chain method calls: `client.organization().federation().issuers()` and `client.organization().federation().rules()`. C# and Go capitalize, giving `client.Organization.Federation.Issuers` and `client.Organization.Federation.Rules`. The shared middle segment in every pair is the `federation` namespace.